**Code review: a per-group message report built on Get Project Usage**

The Python script under review calls the Claude API's beta endpoint `GET /v1/organizations/analytics/projects` (Claude Enterprise plan, `read:analytics` scope) over HTTP and totals messages per RBAC group. Here `body` is the parsed JSON of a single response:

```python
totals = {}
for row in body["data"]:
    key = row["rbac_group_name"]
    totals[key] = totals.get(key, 0) + row["message_count"]
```

**Comment 1: key on the ID.** `rbac_group_name` is a resolved display name, returned next to the ID when name resolution is available. For a deleted group, or one whose name can't be resolved, it is null, so this loop merges all such groups under `None`. The stable key is `rbac_group_id`, a tagged value (`rbac_group_...`) whose spelling matches the spend-limits API.

**Comment 2: confirm the grouping.** Rows contain `rbac_group_id` only when the request grouped by it, so the call must send `group_by[]=rbac_group_id`.

**Comment 3: follow the cursor.** One response may be only part of the result. While the top-level `next_page` is a string, send it back as the `page` parameter; null signals the end. Grouped responses paginate the same way as ungrouped ones.

The revision takes `pages`, the list of all parsed responses:

```python
totals, labels = {}, {}
for body in pages:
    for row in body["data"]:
        key = row["rbac_group_id"]
        totals[key] = totals.get(key, 0) + row["message_count"]
        labels[key] = row.get("rbac_group_name") or key
```

**Comment 4: label the totals.** A user counts toward every group held during each covered UTC day, so group totals can add up to more than the organization's total.